**What goes in `latency_s` depends on the chosen wait**

`latency_s` is a per-row value in the results of an eval hill-climb. When the goal is cutting latency in a Claude-powered app, it holds that task's value on whichever wait was selected as the metric:

| Metric | Value recorded in `latency_s` |
|---|---|
| Time to finish | Seconds for the whole task |
| A first-token metric | The first call's value |

The wait is settled in the latency work, and each row then follows that choice.